An aquarium-care app should let Claude check a tank's latest water readings before giving advice. Its C# developer has the lookup function ready and now needs the SDK classes that describe it to Claude and carry the answer back.

In the Anthropic C# SDK, tool definition classes follow a naming pattern tied to the endpoint. Non-beta calls through `client.Messages.*` use classes named `Tool*` from `Anthropic.Models.Messages`. Beta calls through `client.Beta.Messages.*` use classes named `BetaTool*` from `Anthropic.Models.Beta.Messages`.

The aquarium app calls the non-beta path, so a single import covers it. That namespace also contains `ToolUseBlock`, for Claude's request to use a tool, and `ToolResultBlockParam`, for the result the app returns.

```csharp
using Anthropic.Models.Messages; // Tool*, ToolUseBlock, ToolResultBlockParam
```

If the call later moves to `client.Beta.Messages.*`, the definitions change to `BetaTool*` classes.